`api_key_requester_unconfirmed` and `sandbox_egress_restricted` are two error codes that the Claude API's Enable API Key endpoint can return. The endpoint, `POST /v1/organizations/api_keys/{api_key_id}/enable`, turns a disabled API key back on. Both codes are sent with HTTP status 403, and each one appears as the value of `error.details.error_code` in the response body.